When your latest Claude Code conversation was moved to the background and hasn't finished, you can reach it by attaching from `claude agents`, or choose a different session by running `claude --resume`. The command that won't open it is `claude --continue`, which exits with `Your most recent conversation is running in the background` plus the session's ID. A background session that has finished does open with `claude --continue`, on Claude Code v2.1.257 or later.